# Worked Example: Which Claude Code Managed Settings Does Each Member Receive?

A Claude Enterprise administrator reads the organization's configuration with `GET /v1/organizations/claude_code/managed_settings/configuration`, part of the Claude Code Managed Settings API, which is in beta and restricted to Claude Enterprise organizations. Suppose the response contains these fields, with placeholder group IDs:

```json
{
  "mode": {"type": "rbac_groups"},
  "mode_updated_at": "2019-12-27T18:11:19.117Z",
  "rbac_group_order": ["GROUP_A", "GROUP_B", "GROUP_C"]
}
```

`mode` states how managed settings are served, and its `type` can be `organization` or `rbac_groups`. Here it is `rbac_groups`, so RBAC Group membership decides the outcome. `rbac_group_order` puts the highest-precedence group first: A outranks B, and B outranks C.

- Priya belongs to B and C. The first listed group that contains her is B, so she receives B's settings.
- Marco belongs to A and C. A comes first in the order, so he receives A's settings.
- Dana belongs to none of the three. She receives the default settings if the organization has set a default, and no settings otherwise.

The administrator notices that one ID matches no current group. That is possible in a normal response, because the array names every RBAC Group with settings, deleted ones included.

Had `mode` been `{"type": "organization"}`, Priya, Marco and Dana would all receive the same organization settings, which are set in claude.ai.

The `mode_updated_at` value is an RFC 3339 date-time, and it shows that the mode last changed on 2019-12-27. An organization whose mode has never changed sees `null` there.